**Any gotchas before I require our own storage and key for all new workspaces?** *Longtime admin, first time touching the Enterprise Frontier Safeguards policy.*

The main one is order. **Policy for new workspaces** can require customer-owned storage or a customer-managed key, or it can name a specific bucket or key. Add the bucket or register the key before you require it. Otherwise, no one can create a workspace that keeps Sealed Safety Data, which is the prompts, responses, and model reasoning encrypted in Anthropic's format. You add both resources on the Claude Console's Data retention page with **Organization** selected, and workspaces can use a bucket once **Test setup** passes. Enterprise Frontier Safeguards (EFS) is in beta on Claude Platform.